**When Claude asks for a record that does not exist**

An unknown product or supplier ID does not crash Anthropic's Python inventory agent for the Claude API. The lookup in the `RECORDS` dict falls back to the string "Not found", which goes to Claude like any other result. Every `tool_use` block in the response gets an entry of this shape:

```python
{
    "type": "tool_result",
    "tool_use_id": block.id,
    "content": RECORDS.get(str(block.input["id"]), "Not found"),
}
```

All entries travel together in `{"role": "user", "content": results}`, where `results` is typed `list[ToolResultBlockParam]`.